**Q: Our in-house MCP server is written in Java and Claude Code says it "rejected" some capability. We haven't touched its dependencies in a while. Could the library version matter?**

It could. An MCP (Model Context Protocol) server built on Java MCP SDK 0.17.0 or older can reject Claude Code's elicitation capability. Claude Code reports it as a command-line error with this text:

```
This server (Java MCP SDK 0.17.0 or older) rejected Claude Code's elicitation capability
```

The rejection comes from the server's side, and the message ties it to the SDK version range. That range includes 0.17.0 itself as well as every earlier release. Check which Java MCP SDK version your server's build pulls in.